**Q: My Postgres queries have gotten slow. What does Anthropic's SQL skill suggest checking?**

The sql-queries skill in the Data Analyst plugin of anthropics/knowledge-work-plugins gives five performance tips for PostgreSQL, a heading that also takes in Aurora, RDS, Supabase and Neon. Profile queries with `EXPLAIN ANALYZE`. Create indexes on the columns that are frequently filtered or joined. For correlated subqueries, meaning subqueries that refer to the outer query, use `EXISTS` in preference to `IN`. Where the same filter condition comes up often, use a partial index for it. Finally, when the database is accessed concurrently, use connection pooling.